The `allowed_hosts` setting, spelled `allowedHosts` in the Java and PHP SDKs and `AllowedHosts` in C# and Go, lists hostnames that a Claude Managed Agents environment permits (beta, header `managed-agents-2026-04-01`). It has no effect on the 400 and 403 restriction errors that the Claude API returns to code in a `limited` cloud sandbox. Those responses are produced by the Claude API itself, so a longer hostname list leaves them unchanged. Restricted calls have to be moved out of the sandbox.